**README: `webhooks` profile setup for the `ant` CLI**

This setup gets a person with the admin role in a Claude Console organization an access token that the organization webhooks endpoints accept. It needs the latest version of the `ant` CLI.

**Why a dedicated sign-in.** Those endpoints take an `org:admin` token under one condition: its scope is the default workspace or no workspace at all. Passing `--scope "org:admin"` where the ordinary admin sign-in passes `--admin` yields a token that isn't tied to a workspace.

**Commands.** They change environment variables, so use a shell that you keep for administration.

```bash
ant profile list
unset ANTHROPIC_API_KEY
ant auth login --profile webhooks --scope "org:admin"
export ANTHROPIC_AUTH_TOKEN=$(ant auth print-credentials \
  --profile webhooks --access-token)
```

The first line shows the active profile, marked with an asterisk, so that you can return to it. The `unset` matters because the SDK and the CLI use the key instead of the token while `ANTHROPIC_API_KEY` is set. The name `webhooks` is an example. Pick a name other than the `admin` profile's, and repeat it in both `ant auth login` and `ant auth print-credentials`.

**Sending the token yourself.** In a raw HTTP request, use this header:

```text
Authorization: Bearer <credential>
```

An Admin API key fits the same header. The `x-api-key` header is an alternative for keys.

**Known limits.** With `org:admin` as its only scope, the profile can't call Claude or run your usual commands. Switch back when the webhook work is done, for example with `ant profile activate default` if `default` was active before. The exported token is short-lived, so rerun the `export` command when requests start returning 401.